**Q: In the Claude C# SDK, where do my tools go when I set up automatic tool running, and how do I skip straight to the end result?**

Pass the tools as their own second argument to `client.Beta.Messages.ToolRunner(...)`, after the `MessageCreateParams` that holds the model, token limit and messages. That call creates the tool runner, a beta helper that executes Claude's tool calls for you. Then `await runner.RunUntilDoneAsync()` returns the final message. Below, `getWeatherTool` and `calculateSumTool` are your previously defined tools:

```csharp
var client = new AnthropicClient();
var runner = client.Beta.Messages.ToolRunner(
    new MessageCreateParams
    {
        Model = Model.ClaudeOpus5_6,
        MaxTokens = 1024,
        Messages = [new BetaUserMessageParam { Content = "Weather in Paris? And 15 + 27?" }],
    },
    [getWeatherTool, calculateSumTool]
);

var finalMessage = await runner.RunUntilDoneAsync();
```